`allowedEgressHosts` limits network access for an MCP App (interactive widget) that comes from a server Claude Code connects itself, in a Claude Desktop on 3P Code session on the device or in WSL (19.9903.0 or later). The widget can load only from public websites that it names and that the key allows, so a widget that needs any other host can stay blank. When the key is unset, the widget loads from no website where the unset key turns on the sandbox. On a device with only the local configuration file, it loads from every public website that it names.